# Glossary: Data retention page settings used by Enterprise Frontier Safeguards

The Claude Console's Data retention page (platform.claude.com/data-controls/retention) holds most of the configuration for Enterprise Frontier Safeguards (EFS), which is in beta, on Claude Models on Google Cloud (Anthropic managed).

**Organization.** This choice at the top of the page is where you add cloud resources. EFS can't run without your own bucket. Your own encryption key is optional, and a workspace without one uses an Anthropic-managed key.

**Encryption keys.** Here you register a customer-managed key with Anthropic after creating it in Google Cloud KMS. Don't reuse the bucket's own key, which is created together with the bucket.

**Encryption key.** This workspace setting attaches a registered key so that your data is encrypted with it. The attachment is permanent, so read the limitations of customer-managed keys before saving.

**Sealed Safety Data storage.** This is the first of two workspace storage settings, and your bucket goes here.

**Safety Case and Transcript storage.** The second setting takes the same bucket. Leaving it without a bucket makes the save fail, and after a save it can't be cleared for as long as the workspace is on EFS. If the Console doesn't display this setting, contact your Anthropic account team before saving. If the Console refuses your bucket, contact them before connecting a different one.

**Cloud Audit Logs.** This log leaves out several edits made on the page: changes to storage destinations, to the policy for new workspaces, and to a workspace's storage, key, or Anthropic Human Review.